A company that sells white-label chatbots to dental clinics sets up a separate area for each new clinic. Today an operations person clicks through the Claude Console for every signup, then adds the account engineer by hand, and the backlog grows each week.

The Admin API on Claude Platform handles this from code. A workspace is a unit inside an organization that separates projects, environments or teams while billing stays central. Through the Admin API, an onboarding script can create workspaces, list them and archive them. It can also add a member to a workspace, update that member's role and remove the member.

These calls sit at the organization level. Workspaces and organization members are managed there, not from inside any one workspace, so the script needs Admin API credentials such as a Console Admin API key.